A supermarket chain's reporting service calls `GET /v1/organizations/users` over plain HTTP and always gets 20 people, although its Claude Enterprise organization has thousands. The developer suspects a permissions problem.

The service is reading only the first page. Member and invite lists in the Admin API use ID-based pagination, where an item's ID marks the position from which to continue. The `limit` parameter sets how many items a response holds, with a default of 20 and a maximum of 1,000. Alongside it, a request may include `before_id` or `after_id`, but never both.

Each response supplies `first_id`, `last_id` and `has_more`. To walk forward, the service passes the previous response's `last_id` as `after_id`:

```
GET /v1/organizations/users?limit=1000&after_id=user_01AbCdEfGhIjKlMnOpQrSt
```

It repeats until `has_more` is `false`. The same loop serves `GET /v1/organizations/invites`.